Cloud GPUs for Claude Science work come through a plugin, as the default compute in Anthropic's cloud includes none. The plugin is the one for Modal, listed in the Claude Directory at https://claude.ai/directory/modal. Charges for that usage go to the user's Modal workspace. A member of a Team or Enterprise plan needs an Owner to add the Modal plugin before using it.